For a travel planning service, a developer splits the work among several agents in one session: one looks at itineraries and another writes to the traveler's calendar. She wonders whether the calendar token has to be handed to that second agent separately.

It does not. In Claude Managed Agents (beta), the token belongs in a vault, the collection of credentials for one end user, and the vault is passed once in `vault_ids` when the session is created. In multiagent sessions, vault credentials apply to every thread.

An agent whose own definition declares the matching MCP server authenticates with those credentials. So the developer declares the calendar's MCP server in the calendar agent's definition and stores a credential whose `mcp_server_url` matches that server. When the calendar agent connects, the token is injected automatically.